**Invalid thinking that still reaches the model**

On some Claude models, a thinking block can go through untouched even though the conversation in front of it was edited, and you pay for it. This happens only when the request doesn't set `prefix_mismatch_behavior`. The underlying problem matches that of a `thinking_dropped` entry with `prefix_binding_mismatch`: what precedes the block is no longer what it recorded, so find the change in your code and remove it. To see these cases on the Claude API, send the beta header `thinking-binding-controls-2026-08-01` and look in `input_transformations` for the type `thinking_mismatch_allowed`.